An operations engineer at a restaurant-ordering platform is writing a runbook for connecting Google Cloud projects to Anthropic. Each project handles Claude requests on behalf of restaurants. A colleague suggests noting that any questions at the end can be answered quickly and corrected later.

One question deserves an exact answer in the runbook. When the person who started the link returns to Anthropic's Verification Portal to complete verification, the portal might ask what the AWS account or Google Cloud project is used for. For one that serves end customers, as these projects serve restaurants, the answer to select is **Customer use**.

Correcting it may not be quick, because changing the answer later might require Anthropic support. The runbook should say that the question might appear, name **Customer use** for restaurant-serving projects, and end with checking that the portal shows **Linked**.